A saving of 169,000 hours per month on expenses and accounting, and automation of 75% of expense transactions, are two headline results in one of Anthropic's customer case studies. The hours are saved by customers of Brex, a spend management and corporate card platform, and the study attributes both figures to Claude, which Brex deploys in Amazon Bedrock.